On event morning, a community manager finds that his hosting provider's entire region is down and his server went with it. Agent Battle, the Claude Managed Agents Minecraft workshop in Anthropic's anthropics/cwc-workshops repository, has a fallback for a whole platform region outage, which its runbook `HOST.md` marks as a last resort.

He clones the repo on any machine and runs:

```bash
./host.sh
```

The script prints a new `EVENT_URL`, the event server's address, this time through a quick-tunnel. He puts the new address in `.env.event`, the repo file that points participants at the event, and pushes the change. Each participant then picks it up by running:

```bash
git pull && ./setup.sh --restart
```